**If I set up a routine from the terminal, do I have to recreate it in the browser to see it there?**

No. Routines are now called cloud scheduled tasks in Claude Code, and one saved task is visible everywhere. You can create it on the web at claude.ai/code/routines, in the Desktop app, or in the CLI with `/schedule`. Whichever of the three you pick, the task appears in the other two as well. A cloud scheduled task is a saved prompt plus repositories and connectors that runs automatically in the cloud. The feature is in research preview on Pro, Max, Ultra, Team, and Enterprise plans, so its behavior may change.